`[previous_response]` is the placeholder in the sample prompt for continuing an interrupted Messages API stream on Claude 4.6 and later models. It stands for the partial response saved before the error, and the filled-in prompt is sent as a user message in a new request:

```text
Your previous response was interrupted and ended with [previous_response]. Continue from where you left off.
```

The first sentence shows the model what it had written, and the second tells it to go on. Do not use this prompt for streams with structured outputs or strict tools; send those requests again.